**Q: Simplest idea I have: loop over every Claude model and every effort setting, run my eval on each pair, keep the cheapest passer. Any objection?**

It finds the answer, but you overpay to get it. That loop is a full factorial grid: you are billed for every model and effort pair, and most of those pairs sit in the expensive corner. You are right about one thing, which is that model tier and effort belong in a single two-dimensional search. Explore that surface with a staircase walk instead: move monotonically from cell to cell along the edge between configurations that clear your quality floor and those that miss it. The cells the walk never runs are the costly ones. The method assumes you have an eval that measures quality.